**`roles/claude.user` stops short of usage and cost reports**

`roles/claude.user` (Claude User) is the predefined IAM role on Claude Models on Google Cloud (Anthropic managed) that holds every permission on workspace resources. It includes neither `usageAnalytics.list` nor `costAnalytics.list`. With no other role granted, a Claude User receives an HTTP 403 error on three reporting routes. `GET /v1/organizations/usage_report/messages` and `GET /v1/organizations/analytics/usage` check `usageAnalytics.list`, while `GET /v1/organizations/analytics/cost` checks `costAnalytics.list`. Of the three predefined roles, both permissions belong to `roles/claude.admin` alone.